The Lacuna Research connector lets Claude search five kinds of things in the Lacuna knowledge graph of machine learning and AI research: papers, authors, venues, institutions and research directions. Claude can also use it to look up one specific paper. For that lookup, the Claude marketplace listing names three accepted identifiers: an arXiv ID, a DOI or an OpenReview link.